**Redirecting a helper versus approving its actions**

Nadia, a DevOps engineer, has a helper in Claude Code updating deployment scripts. Midway, Claude tells it to switch to the staging folder, and it complies. It then hits a permission prompt, and Nadia wonders whether Claude can just tell it to go ahead.

The helper is a subagent, an assistant with its own context window and tool access. It treats messages from the agent that launched it as normal task direction, including mid-task course corrections, and it acts on them within its own permission settings. That is why the folder change took effect.

Approval works differently. A message from an agent doesn't count as the user's approval for a pending permission prompt. A go-ahead from Claude leaves the prompt unapproved, so Nadia answers it herself.